A system prompt telling a worker subagent to "check with the senior model first", or telling a coordinator to message that model with `send_to_agent`, asks for something unavailable when the model in question is the session's advisor in Claude Managed Agents (beta). Workers on the roster cannot consult it, `send_to_agent` cannot reach it, and it is invisible to the coordinator's `list_agents` tool. Consultation belongs to the primary thread alone, which is how the `advisor` member of the `multiagent` block is scoped.